# Handover note: the Security posture duties you are inheriting

Welcome to Claude administration. This note covers Security posture, the claude.ai feature that compares our Claude settings with the security controls Anthropic recommends.

**Finding it.** Go to Organization settings in claude.ai and click **Security posture** in the sidebar. The heading you will see is **Security Center**. Both names refer to the same page.

**What you do there.** If your role allows it, you attest. An attestation is your recorded statement of where the organization stands on a control, and it is separate from the outcome of any check. Newcomers tend to assume that only manual controls, the ones a person has to judge, accept attestations. Most controls accept one, automatic controls included, whether their check is passing or failing.

**The question box.** The page may ask a question as you attest, and on some occasions it will require an answer. Your answer is stored as the attestation's comment, with a limit of 2,000 characters. Our security tools never receive that text. The Compliance API's current-results endpoint returns no comments, and an Activity Feed activity carries neither the comment nor any sign that you wrote one.

**What nobody can script.** Through the Compliance API, tools read recorded changes, current results and attestations. Creating an attestation is not possible there, so a person who is allowed to attest has to do it on the page.

**What the page leaves alone.** Security posture only reports. Attesting to a control does not turn anything on or off, and the page never alters our Claude settings.